Keeping chat search terms out of request URLs on members' phones comes down to two version numbers. An iPhone needs Claude for iOS 1.260916 or later, and an Android phone needs Claude for Android 1.261123 or later. Below those versions, the words entered in chat search travel in the URL, where logs might record them. In a Claude Enterprise organization, such logs aren't covered by the customer-managed encryption key (CMEK), the key that the organization supplies to encrypt data such as chat content and attachments.